No second request is needed when an invoice has both header values and several billed rows. One call to the Claude API can return the invoice number, date, customer name and total as single fields, plus a record for each row, such as the widgets and the setup fee. With structured outputs in the Anthropic Python SDK, the row gets its own Pydantic class:

```python
from pydantic import BaseModel


class LineItem(BaseModel):
    description: str
    quantity: float
    unit_price: float


class Invoice(BaseModel):
    invoice_number: str
    date: str
    customer_name: str
    total_amount: float
    line_items: list[LineItem]
```

The repeated part is the field declared as `line_items: list[LineItem]`.